**Q: Two awkward results today in my Claude cost-cutting eval: one model/effort cell landed slightly above the quality floor, another slightly below. Both gaps are smaller than my run-to-run noise. What now?**

Re-run both before acting on either. The noise bar is the run-to-run variation measured from your baseline repeats, and a result within it of the floor is treated as unsettled in either direction.

For the narrow pass, promotion needs n >= 2. The cell gets a second run before it becomes the incumbent, the passing cell whose cost c* is used to prune other candidates, and c* stays where it is until then. For the narrow fail, re-test the cell before the walk steps right to higher effort on its account.